**Q: I'm new to administering Claude. Should we roll out the third-party version of Claude Desktop or the regular one? Nothing stops us from using claude.ai.**

Choose standard Claude Desktop on a Team or Enterprise plan. When an organization can use Anthropic's first-party products directly, the standard version is simpler to deploy and releases new features more quickly.

Claude Desktop on third-party (3P) is the deployment mode that routes model inference through a provider you configure. It is designed for organizations whose security, regulatory, or contractual requirements prevent them from sending data through Anthropic's first-party products, meaning claude.ai or the Claude API. Since you can use claude.ai, you aren't in the group that mode was built for.